Hana consults for two unrelated companies that both use Claude. While tidying up for the first, she pastes an ID copied from her notes and gets "not found" back, although she is sure she saw that Artifact recently.

The Claude Compliance API's Delete Code Artifact endpoint, `DELETE /v1/compliance/apps/code/artifacts/{artifact_id}`, returns 404 when the Code Artifact doesn't exist, and also when it belongs to another parent organization. If Hana's ID came from the second client's parent organization, or contains a typo that matches nothing, 404 is the expected answer. An Artifact that was already deleted produces a 404 too.

There is one exception: when the server cannot delete in every organization that the API key reaches, it responds with 403 and the error code `deletion_not_allowed` in place of the 404. Hana should check where the ID came from before trying again, since a successful delete is irreversible.